Only 2 errors appeared in the first survey build of 2,513 lines of Rust that had been written compiler-blind, and the second round had 0. All 7 files were translated, and the first Step 5/6 run passed 11/11 tests. These numbers belong to Run 3, the 2026-06-11 C → Rust test of the Claude Code Migration Kit published by Anthropic. Its run notes give the credit for the low initial error count to the rulebook, which carried the amendments written during Run 2.